Nothing has to be opted into for Claude to get `zoom` during computer use on the Claude API: it arrives enabled along with the rest of the toolset's 17 member tools (the individual desktop actions). The decision left to the developer is what to turn off. To withhold `zoom`, key it by name and set `enabled` to false:

```json
{"type": "computer_toolset_20260801", "configs": {"zoom": {"enabled": false}}}
```

The optional map that holds this setting is the computer toolset's `configs`.